**I operate an authorization server for our MCP server, and its redirects don't include `iss` at all. Will Claude Code users hit the issuer check?**

That depends on your metadata. During an MCP OAuth sign-in, Claude Code checks the `iss` parameter on the redirect against the issuer in the server's OAuth metadata. A redirect with no `iss` parameter normally passes that check. The exception is a server whose metadata sets `authorization_response_iss_parameter_supported`: in that case, a redirect that arrives without `iss` makes Claude Code fail the sign-in. If your metadata sets that field, have your redirects return `iss` with the same issuer the metadata advertises.